**Keeping the event loop free during a hook's HTTP request (Claude Agent SDK, Python)**

A request made with `urllib.request.urlopen` is blocking, while a Python hook callback in the Claude Agent SDK is written as an `async` function. Calling the request directly would hold up the event loop. Moving it to a thread avoids that. Suppose `_send_webhook` is your synchronous helper that performs the POST; inside the callback, an `except Exception` branch prints any failure without raising, and the call itself goes through `asyncio.to_thread`:

```python
try:
    await asyncio.to_thread(_send_webhook, input_data["tool_name"])
except Exception as e:
    print(f"Webhook request failed: {e}")
```